**Ten times more likely to become full-time hires**

A 10x higher likelihood of converting to a full-time hire is the result that an Anthropic case study reports for candidates selected on demonstrated skills, measured against those surfaced by conventional resume-driven methods. The candidates in question were identified by Skillfully, a small North American recruiting company that uses Claude to run AI-powered job simulations where applicants show what they can do.